**Seeing both the program and its request**

A client can read the script that Claude wrote along with the tool call that the script is waiting on, because the Claude API returns them together when execution halts at your tool. This happens in programmatic tool calling, which requires `code_execution_20260120` or later. The program text is in `input.code` of the `server_tool_use` block whose name is `code_execution`. The waiting call follows in `content` as a `tool_use` block, and a `container` object identifies the sandbox. The response signals the pause with `"stop_reason": "tool_use"`.